A real-estate site has sent its property listings to Claude in one job for rewritten headlines. The job has finished, and the developer wants to step through the answers one listing at a time. The Message Batches API in the Anthropic C# SDK supplies results through `client.Messages.Batches.ResultsStreaming(batch.ID)`, which C# code consumes with `await foreach`. Every item exposes two properties she needs: `CustomID`, the label given to the request at submission, and `Result`, the outcome of that request.

```csharp
// client is an AnthropicClient; batch has ended
await foreach (var item in client.Messages.Batches.ResultsStreaming(batch.ID))
{
    if (item.Result.TryPickSucceeded(out var ok))
    {
        foreach (var text in ok.Message.Content.Select(b => b.Value).OfType<TextBlock>())
        {
            Console.WriteLine($"{item.CustomID}: {text.Text}");
        }
    }
}
```

In this loop, `CustomID` says which listing is at hand, and `Result` yields its headline when the request succeeded.